**Choosing between a skill, a plugin, and Instructions for Claude**

The unified Claude experience, in which chat and Claude Cowork share one conversation, offers three ways to shape how Claude works. The right one depends on how widely the guidance should apply.

**The guidance covers one kind of task.** Use a skill. A skill is a written description of how you like a task done, and Claude follows those steps whenever that task comes up. The format of a weekly report is a typical case, because those steps matter only when the report is being made.

**The guidance should hold in every conversation.** Use **Instructions for Claude**, found under **Settings > Your Claude**. Tone belongs here, since a preference about tone isn't tied to one task. If you used Cowork before, read this setting through. Cowork's **Global instructions** are part of it, so check that the instructions say what you want.

**You want a set of capabilities for your job.** Add a plugin. A plugin bundles skills and connectors for your role. Connectors are the links to apps such as Google Drive, Gmail, or Slack.

| Need | Choose |
|---|---|
| Steps for formatting a weekly report | Skill |
| A tone for all conversations | **Instructions for Claude** |
| Skills and connectors packaged for a role | Plugin |

The three aren't managed in one place. Skills, plugins, and connectors are handled from **Customize** in the sidebar, at claude.ai/customize. Some sidebars show **Plugins** or **Explore** instead, and you manage them there in that case. Preferences for every conversation are set in **Settings > Your Claude**.